**Loading an entire codebase into Claude Opus 5.6 through the Batch API. Do my batch and caching discounts survive at 800k tokens?**

Yes. Prompt caching and batch processing discounts apply at their standard rates across the full 1M token context window on Claude Opus 5.6. The base rate holds as well: Claude 4.6 and later models and Claude Mythos Preview include the whole window at standard pricing, so a 900k-token request is billed at the same per-token rate as a 9k-token request. The Batch API's discount is 50 percent on input and output tokens, and the price of a cache read depends on the model.

Claude Haiku 5.5 is the exception. It is priced by prompt length, and a request whose prompt is over 100,000 tokens pays higher prices.